A clinic has just filed its first federal complaint of the semester for a client with a disability. The student building the case calendar needs two early markers: how long there is to get the papers to the defendant, and when the parties' early conference should happen.

The federal plausibility bands in Anthropic's legal-clinic plugin (Claude for Law School Clinics), a table of rough windows for checking student dates, cover both. Rule 4 service of process is listed at 90 days after the complaint is filed, citing FRCP 4(m), and the court may extend it. The Rule 26(f) conference is listed as coming before the scheduling order, typically about 21 days before Rule 16, citing FRCP 26(f).

Local rules vary for that conference, so the student has to confirm the court's own rule. The plugin checks plausibility and leaves the computation to him.